**Invisible Unicode characters in Claude Code pastes**

Invisible Unicode characters can travel along with text that you paste into the Claude Code prompt. Claude Code removes them from the paste, and the removal happens when you press Enter. For example, if you copy a block of text from elsewhere and it carries such characters, pressing Enter in Claude Code is the point at which they get stripped out.